**Q: So I was browsing the anthropics organization on GitHub over lunch and spotted a repo named claude-quickstarts. What's actually in there, and is it something Claude Platform recommends?**

That repository, https://github.com/anthropics/claude-quickstarts, holds the Quickstarts: applications built with the Claude API that you can deploy. Claude Platform links to it as one of its learning resources, so you found the official location. The word that distinguishes the Quickstarts is "deployable", since each one is an application. For replicable code samples and implementations, the matching resource is the Claude Cookbook at https://platform.claude.com/cookbook. Use the Quickstarts repository when a deployable Claude API application is the thing you want to study or start from.